A model gateway, which receives model calls from a self-hosted Claude Managed Agents server, expects requests in a particular shape. The server can send three such formats, called `anthropic-messages`, `bedrock-invoke`, and `vertex-raw-predict`. It doesn't pick one by default, so an operator who sets `inference.provider: gateway` has to name the format that the gateway accepts. That choice goes in `inference.gateway.format`, whose environment variable is `CMA_INFERENCE__GATEWAY__FORMAT`.